**I'm cleaning up old model IDs. My guess is that Claude Opus 4 should move to Opus 4.6, matching how Sonnet 4 moves to Sonnet 4.6. Correct?**

You have the Sonnet half right. When Anthropic announced on April 14, 2026 that it was deprecating both models, it recommended Claude Sonnet 4.6 as the replacement for Claude Sonnet 4 (`claude-sonnet-4-20250514`). For Claude Opus 4 (`claude-opus-4-20250514`), the recommended target was Claude Opus 4.8, not Opus 4.6. The same announcement scheduled the retirement of both older models on the Claude API for June 15, 2026, about two months after the deprecation notice. Search your configuration for those two dated IDs and map the Sonnet one to Claude Sonnet 4.6 and the Opus one to Claude Opus 4.8.